**`bucket_width` omitted from Get Per-User Cost**

`bucket_width` is the optional time-bucket parameter of `GET /v1/organizations/analytics/user_cost_report`, the legacy Claude Enterprise endpoint that reports cost per user. When a request omits it, rows are not divided by time: each row aggregates the whole requested range. The range boundaries are adjusted first, with the requested `starting_at` and `ending_at` each rounded down to the hour. In the call below, the rows aggregate from 09:00 to 17:00 UTC.

```bash
curl -G https://api.anthropic.com/v1/organizations/analytics/user_cost_report \
    -H 'anthropic-version: 2026-10-21' \
    -H "Authorization: Bearer $ANTHROPIC_API_KEY" \
    -d 'starting_at=2026-09-01T09:30:00Z' \
    -d 'ending_at=2026-09-01T17:45:00Z'
```